Knitters ask a pattern assistant short questions such as "What does this row mean?", yet each request carries the same long stitch glossary and house style notes. Replies start slowly, and most of the bill pays for text that never changes.

Prompt caching in the Claude API is meant for this: it caches prompt content and reuses it across requests. The developer puts the glossary and style notes at the start of the prompt, sets a cache breakpoint (the marker for what to cache) after them, and lets the knitter's question follow.

Prompt caching stopped requiring a beta header on December 17, 2024. At that point it was stated to reduce costs by up to 90 percent and latency by up to 80 percent. Both figures are upper bounds, and the price of a cache read differs by model.